`managed-settings.json` is the platform-independent template among Claude Code's MDM (mobile device management) deployment examples, kept in `examples/mdm` of the anthropics/claude-code repository. It can be used on any platform, and it is deployed to the system config directory. Like the other templates in that directory, it encodes the minimal example setting `permissions.disableBypassPermissionsMode`. The README warns that these templates are community-maintained and may be unsupported or incorrect.